**To save tokens I rewrite old messages and drop unused tools between turns. Any reason that would be a problem on Claude Haiku 5.5?**

It is one if your Messages API code sends thinking blocks (the content blocks from the model's thinking) back in later requests. In that case, keep a Claude Haiku 5.5 conversation append-only: add new turns at the end, and leave `system`, `tools` and the earlier `messages` exactly as they were from one request to the next. Rewriting old turns and pruning tools both break that rule.

A related rule covers stored conversations. If you save them and replay them later, send each one, with its thinking blocks, through the account that produced it rather than through a different account. Both items apply when migrating from any earlier Haiku model.